# Troubleshooting: the server logs "environment key is within 30 days of expiry"

**Applies to:** self-hosted Claude Managed Agents, installed on Kubernetes with the `cma-server` and `cma-sandboxes` Helm charts.

**Symptom.** The server's log repeats a warning that starts `environment key is within 30 days of expiry`.

**Cause.** An environment key lasts 365 days. Once a key enters its final 30 days, the server writes this warning on every request made with that key. The fix depends on who created the key.

**If the charts created the key.** The only renewal mechanism is the server chart's `helm upgrade`. Whenever it runs and finds that the key expires within 60 days, it stores a fresh key in the Secret. A key that shows this warning is already inside that window, so an upgrade now replaces it. Change to the top directory of the archive for the release that you have installed, and run:

```bash
helm upgrade cma-server kubernetes/server/chart --namespace cma-server -f cma-server-values.yaml --wait
kubectl -n cma rollout restart deployment/cma-dispatcher
```

Don't skip the second line. The dispatcher is the component that polls the server for work and gives each session a sandbox pod, and the restart makes it read the new key.

**If you created the key yourself.** Running the two commands above won't help, because the charts renew their own key and no other. A key that you made for your own workers has to be replaced with `cma-server-admin`, the admin CLI at the top of the release archive.

**Prevention.** For the charts' key, run both commands at least once during its last 60 days. The window opens 30 days before the warning starts. The dispatcher's certificate has a separate lifetime of 825 days and also has to be renewed before it expires.